A subtitle translation service keeps an internal table of the Claude API features it uses, with one column for zero data retention status. The developer is about to enforce the argument types of a `save_subtitle` tool and has to fill in the new row.

The feature is strict tool use, enabled with `strict: true` on the tool definition, and the accurate entry is "eligible, qualified." Under that status, prompts and Claude's outputs are not stored. Only the JSON schema is cached, for up to 24 hours since last use, because strict tools go through the same grammar pipeline as structured outputs. For this service, the dialogue lines and their translations are prompts and outputs, while the `input_schema` of `save_subtitle` is the cached part.

The row needs one more note: restrictions apply to the models Anthropic designates as Covered Models, so the developer should check whether the chosen model is one.